**Finding out what happened to a cloud job Claude lost track of**

Before repeating a long job in a claude.ai chat or Claude Code cloud session, ask Claude to find its outcome using the MCP (Model Context Protocol) server's other tools. Do this when Claude says the server no longer knows the MCP task, since the result may be gone. A different report calls for one step first: when status checks failed and tracking stopped, the work may be continuing, so request another check and turn to the other tools only if no result follows. An MCP task is a tool call the server runs as a job.